# Design note: training plan for a Claude Enterprise rollout

**Goal.** Give the people planning the rollout and the people using Claude the Claude Academy courses that match their roles.

**Rollout owners.** They take "Deploying Claude Enterprise with confidence: The five decisions that shape your rollout" (14 lessons, 1 quiz, 2.5 hours). The course has an organization settle five decisions that shape how Claude works for it:

1. Structure & Identity
2. Access
3. Governance
4. Spend
5. Visibility

The decisions are recorded in a rollout plan that the organization keeps, so the course leaves a working document behind.

**Staff who delegate multi-step work.** They take "Introduction to Claude Cowork" (14 lessons, 1 quiz, 2.5 hours). It teaches handing multi-step work to Claude in Cowork, which means setting up workspaces, giving context, running task loops, and using plugins for research, documents and browser tasks.

**Teams that work in Slack.** Claude Tag is the product that brings Claude into a team's Slack workspace. "Introduction to Claude Tag" (11 lessons, 1 quiz, 2.5 hours) shows where to hand it work, how to steer and correct it, and which habits help a team get more from it over time.

**Team leads.** They take "Building effective human-agent teams (beta)" (5 lessons, 1 quiz, 45 minutes). It explores the benefits of moving from single-player to multiplayer AI and how to prepare a team for the shift. This course is marked beta.

**Time cost.** The Enterprise, Cowork and Claude Tag courses are 2.5 hours each. Someone who takes all four spends 8 hours 15 minutes.